**Why do some old Anthropic TypeScript SDK examples mention claude-2? When did that start?**

It started with version 0.5.4 of the Anthropic TypeScript SDK, released on 2023-07-11, which changed the API examples to reference the claude-2 model. The change was to the sample code, so `claude-2` in an SDK example points back to that July 2023 update. Later releases added newer model names. For instance, version 0.24.0 added `claude-3-5-sonnet-20240620` on 2024-06-20, and version 1.24.0 added `claude-opus-5-6` and `claude-sonnet-5-6` on 2026-12-21. Read the `claude-2` reference as a record of what the examples used from 0.5.4, since it says nothing about which model to pick now.